A machinist helping with quotes reads a written spec that mentions a slot but gives no depth and no tolerances. He suggests filling the gaps with what the shop normally holds.

The rfq-to-quote skill of the Claude for Manufacturing plugin does not allow that on Path A, its route for text specifications without a drawing. A dimension the text does not give is not invented. It goes on `unreadables`, the estimate's list of such gaps, and becomes a question to the customer. If a feature cannot be built without that dimension, it is not built.

Missing tolerances get the same treatment: the value stays null and goes on `unreadables`. The plant's usual tolerance is not applied, because with no drawing there is no general note to apply.